Two pieces of state must survive from one turn to the next when a Python program watches for prompt cache misses on the Claude API: the growing message list and the latest response `id`, initially `None`. A turn adds the user's text, makes the call, reports a reason if both `diagnostics` and `cache_miss_reason` are non-`None`, and then updates both pieces. The `diagnostics` argument of `client.beta.messages.create` is what enables cache diagnostics.

```python
client = anthropic.Anthropic()
SYSTEM = "You are an AI assistant analyzing a large document. <document>...</document>"
messages, prev_id = [], None

for text in ["Summarize section 1.", "Now section 2.", "Now section 3."]:
    messages.append({"role": "user", "content": text})
    response = client.beta.messages.create(
        model="claude-opus-5-6",
        max_tokens=1024,
        cache_control={"type": "ephemeral"},
        system=SYSTEM,
        messages=messages,
        diagnostics={"previous_message_id": prev_id},
    )
    diag = response.diagnostics
    if diag is not None and diag.cache_miss_reason is not None:
        print(diag.cache_miss_reason.type)
    messages.append({"role": "assistant", "content": response.content})
    prev_id = response.id
```